**`humans` and `"!pr/authors"` in a Claude Approvals `from` list**

The `from` list in a Claude Approvals `seats` entry says who can fill a seat on a GitHub pull request. `humans` doesn't screen out a machine user, a user account that a script or an agent drives; such an account can fill the seat. Keeping one out takes an exclusion with its login:

```yaml
seats: [{ count: 1, from: [humans, "!pr/authors", "!acme-ci"] }]
```

`"!pr/authors"` excludes the pull request's known authors. On a pull request from a fork, Approvals can miss who pushed.